Before a session, a recording studio's setup helper asks Claude to read an audio-interface compatibility page and inspect the studio computer. The first reply stops early, asking for a command and showing no page.

On the Claude API, web fetch (a server tool) is deferred while a client tool is waiting. The Python handler answers only the `tool_use` blocks, where `run_locally` is the studio's own function:

```python
tool_results = [
    {"type": "tool_result", "tool_use_id": block.id, "content": run_locally(block)}
    for block in response.content
    if block.type == "tool_use"
]

if response.stop_reason == "tool_use" and tool_results:
    continuation = client.messages.create(
        model="claude-opus-5-6",
        max_tokens=4096,
        tools=tools,
        messages=[
            *messages,
            {"role": "assistant", "content": response.content},
            {"role": "user", "content": tool_results},
        ],
    )
```

The `tools` array must stay the same, and the user message holds only results. A deferred fetch runs on this request, and its `web_fetch_tool_result` is the first block of `continuation.content`.